The cash-flow-snapshot skill, part of Anthropic's Small Business plugin in the GitHub repository anthropics/knowledge-work-plugins, produces a 30/60/90-day cash flow forecast and can also run on a schedule. Its monthly preset is a cash heads-up delivered before the month turns. The skill's instructions state that "Scheduling is a property of this skill," so the plugin has no separate command for setting up the recurring forecast.